A birdwatching app's sighting-summary agents run on one Docker Compose host with self-hosted Claude Managed Agents. Its maintainer has restored a backup and wants the API answering while the sandboxes stay down, so that he can correct the records first.

Naming the service starts only the server:

```bash
docker compose up --build -d cma-server
```

A stack that uses `docker-compose.scale.yml` needs its load balancer as well, which takes `lb` at the end:

```bash
docker compose up --build -d cma-server lb
```

He should also check the version that he's going back to. A release earlier than 0.16.0 has earlier service and command names, and those names must be used from this step through the rest of the restore. That condition holds for Kubernetes deployments as well as Docker Compose.